There is a gap between requesting a pause and its completion on a self-hosted Claude Managed Agents server, typically no longer than 30 seconds. Session labels in the server's console won't settle the question, because sessions can read **Idle** while the agent itself is marked **Pausing…** or **Paused**. Check the agent instead. In Python, with `agent_id` holding the agent's ID, repeat this call until the `type` in the result changes from `pausing` to `paused`:

```python
client.beta.agents.retrieve(agent_id).to_dict().get("status")
```